`inferenceProvider` is the managed configuration key that selects the inference provider for Claude Desktop on 3P (third-party inference), and the value `bedrock` selects Amazon Bedrock. Alongside it, the configuration supplies a region and exactly one credential source, such as a bearer token or a named profile. In a macOS `.mobileconfig` payload, the provider and region keys look like this:

```xml
<key>inferenceProvider</key>
<string>bedrock</string>
<key>inferenceBedrockRegion</key>
<string>us-west-2</string>
```